Elena, a security analyst at a health insurer using Claude Enterprise with the HIPAA configuration, blocked a connector to an outside service last week. Today she sees a developer's Claude Code session still working with that same service. The developer explains that he installed a plugin.

A connector block does not cover this case. Some plugins include their own MCP server for the same service, and blocking the connector leaves such a plugin and its server working. Local MCP servers that Claude Code starts, including those from plugins, have the developer's own access by default.

To close the gap, Elena restricts MCP servers in the managed settings that her team installs on each computer. Managed MCP configuration, such as an allowlist of servers, decides which MCP servers Claude Code loads.